Reading part of a file rather than all of it, in Anthropic's beta Managed Agents API, takes a pair of line numbers in the form `[start_line, end_line]`. Numbering is 1-indexed and both endpoints are included. Giving 0 or a negative value as `end_line` extends the read to the end of the file, and supplying no pair returns the whole file. The `read` tool of the `agent_toolset_20260401` toolset accepts this pair as `view_range`; here it covers line 50 onward.

```json
{
  "file_path": "main.go",
  "view_range": [50, 0]
}
```